**Silent connector sign-in with an AD FS federation service**

A manufacturer authenticates its Windows plant supervisors through AD FS. Hana wants the maintenance-records connector in Claude Desktop to connect them with the Windows account they already use.

In Claude Desktop 20.10192.0 or later, she sets the managed MCP server's **OAuth** menu to **Bring your own client** and turns on **Auto-connect** (`oauth.autoConnect`). In **Authorization server** she enters the address that ends in `/adfs`; filling in **Authorization URL** and **Token URL** is the alternative. The entry also needs **Client ID** and a **Scope** that includes `openid`.

Each device needs a change too. Hana uses the Group Policy setting **Site to Zone Assignment List** to put the federation service's address, such as `https://adfs.example.com`, in the Local intranet zone. Separately, the AD FS server itself must be set, with `Set-AdfsProperties` in PowerShell, to accept the Windows sign-in.